**A card in Slack that nobody else can see**

Someone reading a Slack thread may find a card marked "From Claude, only you can see this," describing a task Claude could take on and showing the buttons **Yes, do it** and **No thanks**. The other people in the channel don't see that card, because it's shown to a single person. Claude Tag calls this kind of offer a private suggestion.